**How to Tailor the Code Review Plugin to a Repository**

The Code Review Plugin from Anthropic's claude-plugins-official repository reviews pull requests (PRs) with the `/code-review` command. Its configuration lives in one command file, `commands/code-review.md`.

**Step 1: Know the default agents.** Out of the box there are two agents that check compliance with CLAUDE.md guideline files (two for redundancy), one bug detector limited to obvious bugs in the changes, and one history analyzer that gets context from git blame and history. Every issue they raise is then given its own confidence scorer, which rates it independently.

**Step 2: Change what gets reviewed.** Edit `commands/code-review.md` to add agent tasks or modify existing ones. Possible additions include:

- security-focused agents
- performance analysis agents
- accessibility checking agents
- documentation quality checks

**Step 3: Set the confidence threshold.** The threshold is the score below which an issue is dropped, and it defaults to 80. Locate this line in the same file:

```markdown
Filter out any issues with a score less than 80.
```

Replace `80` with the value you prefer, anywhere from 0 to 100.

**Step 4: Improve what the agents read.** The plugin's README recommends writing specific CLAUDE.md files, on the grounds that clear guidelines produce better reviews. It also suggests including context in PRs, which helps the agents understand intent.

**Step 5: Make it routine.** Set the review up to run automatically as part of the PR workflow, and update CLAUDE.md as patterns show up in the reviews.